**Role is either "user" or "assistant", both valid. Why won't this pass as a `MessageParam`?**

```python
def row_to_message(role: Literal["user", "assistant"], text: str) -> MessageParam:
    return {"role": role, "content": text}
```

Anthropic Python SDK v2, loading chat rows from a database.

**Answer:** In v2, `MessageParam` is a union with one type per role, and the dict has to match one member. A `role` that could be either value fits neither the user type nor the assistant type. Only type checking is affected; the function still runs. Build the dict one role at a time:

```python
def row_to_message(role: Literal["user", "assistant"], text: str) -> MessageParam:
    if role == "user":
        return {"role": "user", "content": text}
    return {"role": "assistant", "content": text}
```